**`dotnet run` for the C# MCP weather server**

`dotnet run` is the command that starts the C# weather server built in the Model Context Protocol (MCP) "Build an MCP server" tutorial. Once started, the server listens for incoming requests on standard input/output, the STDIO transport. Because JSON-RPC messages would be corrupted by other output on stdout, a STDIO server like this one must never use `Console.WriteLine()` or `Console.Write()`.

```bash
dotnet run
```